**Q: I believe a Claude Code hook can call a tool on an MCP server directly. Am I remembering that correctly, and what's the hook type called?**

A: You're remembering correctly. Claude Code 2.1.118 gave hooks the ability to invoke MCP tools directly. The hook type to use is:

```
type: "mcp_tool"
```

A hook declared with that type invokes an MCP tool itself, meaning a tool provided by an MCP server. The capability dates from 2.1.118, so a hook configuration that uses `type: "mcp_tool"` needs that version of Claude Code or a later one.